**A log that shows `{}` for every streamed tool call**

A handler that logs tool arguments from the opening event of a Claude Messages API stream records `{}` for every call, even when Claude is filling in a filename and many lines of text. The handler is looking too early. Arguments are delivered after the opening event, as string pieces that only form the full input when joined and then parsed at the close of the block. Each piece sits in the `partial_json` field of an `input_json_delta` event. The `input: {}` seen in `content_block_start` is a placeholder and does not hold the arguments.